**Pulling a patient's chart and notes from an EHR**

Retrieving a patient's chart and notes from an electronic health record system is done in Claude for Healthcare by connecting to the EHR's FHIR R4 endpoint through SMART on FHIR. Providers are the audience Anthropic lists for this task, and the skill that carries it out is `fhir`, at `skills/fhir`. It should not be confused with `fhir-developer`, which covers FHIR API development. The plugin is experimental and not validated for clinical use.